**Resending stored browsing history with one broken result**

Imagine reloading a saved browsing conversation and appending a correctly formed new message. A result from many turns back is missing its `toolset_name` field. The request fails and Claude produces nothing, because the Claude API checks all browser member calls and results in the conversation, along with the `browser_toolset_20260801` entry, ahead of running the model. The failure arrives as `invalid_request_error`, and the repair belongs in the old block, not the latest message.